**Base model ID pattern for Claude on Amazon Bedrock**

A base Bedrock model ID is the part of an inference profile ID that follows the routing prefix. For most Claude models it has the form `anthropic.claude-{family}-{version}`, with hyphens in the version and nothing after it:

```text
anthropic.claude-fable-5-2
anthropic.claude-opus-4-7
anthropic.claude-sonnet-4-6
anthropic.claude-haiku-5-5
```

Claude Opus 4.6 departs from the pattern by ending in `-v1`, so its base ID is `anthropic.claude-opus-4-6-v1`. Four other models use dated IDs that end in `-v1:0`.